A Claude API user profile can be `active` in the Cyber Verification Program while tiers `a` (Specialized Access), `b` (Red Team Access) and `c` (Defense Access) are all `inactive` and `requirements` is `null`. This happens when the profile has only the program's access to earlier models, which is not a tier. Code that depends on a tier should read that tier. These values live under `programs.cyber` in the beta Create User Profile response, beside `programs.efs` for Enterprise Frontier Safeguards, shown as `null` in Anthropic's example. Under `user-profiles-2026-09-04` and earlier beta headers, `trust_grants` replaces `programs`.